**Does leaving spent reminders in history inflate input tokens?**

It does not. Suppose a Claude API tool loop has appended the same one-turn reminder ten times, once after each round of tool results. Nine copies have a later user message and render nothing; the last one renders. The nine add zero input tokens to the response's usage, and a token count ignores them as well, because counting follows what the model actually receives. The behavior belongs to turn-scoped system messages, created with `clear_at: "next_user_message"` in the beta enabled by `mid-conversation-system-clear-at-2026-08-21`.